**Q: Quick way to check which AWS region Claude Code ended up using on Bedrock?**

Run `/status` inside Claude Code. On Amazon Bedrock, its output shows the resolved AWS region. When that region came from your AWS config files or from the default fallback, `/status` also notes where it came from. That note is useful because the region can come from several places: Claude Code checks `AWS_REGION`, then `AWS_DEFAULT_REGION`, then the `region` on your active AWS profile, and finally falls back to `us-east-1`. If `/status` reports the default fallback, none of the earlier places supplied a usable region name.